**Q: My Claude Code workflow spawns a lot of agents and the list is hard to scan. Can I narrow it by status? Separately, where do skills show up in the plugin screen?**

Claude Code 2.1.186 (June 22, 2026) added something for each.

To narrow the list, open `/workflows`, go to the agent detail view and press `f`. That key filters by status.

For skills, run `/plugin` and open the Installed tab, where the same release added a "Skills" section.

Both features date from 2.1.186. If pressing `f` does nothing in the agent detail view, or the Installed tab has no "Skills" section, run `claude --version` to see whether your install predates that release.